Two requests reach Henrik, who looks after developer tooling at a travel company. The bookings team has written instructions for Claude Code about their own data conventions, which matter only in their codebase. The brand team has written copy rules that all forty repos should follow. So far both sets have travelled by chat message.

Both are skills, folders with a `SKILL.md` file that says when they trigger and what Claude should do, and Claude Code offers two ways to deliver one. A skill placed in the repo at `.claude/skills/<name>/` ships with the code, which suits the bookings conventions, for example at `.claude/skills/bookings-data/SKILL.md`. A skill can also be distributed organization-wide through a plugin, which suits the brand rules.

Updates differ as well. Repo skills arrive on a pull. A plugin needs a new release and an admin to turn on auto-update, which is off by default for a marketplace you host.